**I'm brand new to Cowork. Where do I hook it up to our other tools, and does that mean handing it the keys to everything?**

In Claude Cowork, go to Customize → Connectors. Connectors are the links that let Cowork work directly with your systems, such as HubSpot, Google Drive or BigQuery in a marketing setup, and Cowork is more powerful with them in place. Connecting a tool leaves you in charge, since you control the permissions and the access. To take one case, a marketer preparing an ad performance recap would open Customize → Connectors and connect HubSpot so that Cowork can pull campaign performance and attribution.